Before limiting how much a model may think, a school district's systems administrator has a worry. Suppose Anthropic recommends a higher starting point for the model than the ceiling she plans to set. Would teachers' new chats begin above her limit?

In Claude Desktop on third-party (3P), they won't. Each model normally starts at Anthropic's recommended effort level, which is the amount of thinking Claude puts into each response. The `maxEffort` field on the model's `inferenceModels` entry sets its highest level. When the recommended level is above that cap, the model starts at the cap instead.

```json
{
  "inferenceModels": [
    { "name": "claude-opus-5", "maxEffort": "medium" }
  ]
}
```

With this entry, if the recommended level of Claude Opus 5 is higher than medium, it starts at medium. She needs no second setting to pull the starting level down.